Printing what an agent wrote, such as a release note draft, means pulling `block.text` out of each content block whose `block.type` equals `"text"`. Those blocks are found in `event.content`. On the event stream of a Claude Managed Agents session, which is a beta feature, the events to inspect for this text are the ones typed `agent.message`, as this Python check shows:

```python
if event.type == "agent.message":
    for block in event.content:
        if block.type == "text":
            print(block.text)
```